To have Claude Cowork run a task the same way on every occasion, a user captures it in a single markdown file, called a skill. An illustration from Anthropic's guide "Deploying Claude across your organization" is a `/variance-analysis` skill that "knows your tables, your thresholds, and your CFO's preferred format." Creating a skill like this is Level 2 of the guide's maturity model, which spans Level 0 through Level 4.